An insurance company runs Claude Managed Agents on its own servers. One agent sorts through thousands of claims by writing a script that starts a helper agent for each claim. The operations engineer wants to know how many of those helpers one server will work on simultaneously.

The feature in use is dynamic workflows, which is in beta. With it, an agent writes a script that starts many agents and combines their results, and the self-hosted server executes the script in the background as a workflow run.

The engineer's answer depends on the `scheduler.max_concurrent_turns` setting. At its default value, each self-hosted Claude Managed Agents server runs up to 128 workflow agents at once. That per-server figure is separate from the 1,000 agents that one run can start by default. If the claims runs often come near 128 agents at once, each server should get 4 vCPUs and 8 GiB of memory.